Eight paragraphs of itinerary notes arrive in one lump: that is what volunteers see in a festival-staffing assistant built on Claude Managed Agents, after staring at an empty panel. The developer considered faking a typewriter animation, but it could only begin once the text had arrived.

The wait comes from the default behavior of the session event stream. Response text is delivered as buffered `agent.message` events, and each is emitted only after the model request that produced it completes.

Event deltas remove the wait by letting the client render the text incrementally, as a live preview, while the model is still generating. They are in beta under the header `managed-agents-2026-04-01`. In the Python SDK, the opt-in happens when the stream opens:

```python
with client.beta.sessions.events.stream(
    session.id, event_deltas=["agent.message"]
) as stream:
    for event in stream:
        print(event.type)
```

The preview is best-effort, so replace it with the buffered `agent.message` when that arrives.